Some scheduled work needs files that live on your own computer rather than in the cloud. Claude Code covers that need with a local option that executes on your machine and can reach local files: Desktop scheduled tasks. A cloud scheduled task, the research preview feature once known as a routine, executes on Anthropic-managed cloud infrastructure or a self-hosted environment instead, which makes the Desktop kind the match when local file access is what the job requires.